**The SQL behind Postgres transcript storage in the Python Agent SDK**

One statement writes several transcript entries at once in the Claude Agent SDK for Python's example Postgres store: a multi-row `INSERT ... SELECT unnest($entries::jsonb[])`. That is the adapter's `append()`. Reading them back in order relies on the `seq` column, using `SELECT entry ... ORDER BY seq`, which is the adapter's `load()`. The class is `PostgresSessionStore`, a reference implementation of the `SessionStore` protocol that is copied into a project and is not maintained as production code.